**Q: I assumed that running Claude Desktop against a third-party provider gets you a stripped-down chat window. Do we lose the coding and research features?**

No, it isn't a reduced client. Claude Desktop on third-party (3P), the deployment mode that sends model inference to a provider your organization configures, delivers the full Claude Desktop experience. Users get both the Claude tab and the Code tab, including file creation, multi-step research, and sub-agent coordination. Unified Claude combines chats and longer tasks into one experience.

One difference concerns timing: standard Claude Desktop on a Team or Enterprise plan releases new features more quickly than Claude Desktop on 3P does.